**What are the write actions called in the Microsoft 365 connector's settings? Looking for the send-email one.**

The settings of Claude's Microsoft 365 connector list them under the label "Write/delete tools", and that group includes the tool `outlook_send_mail`. Write tools are the capabilities that let Claude act in Microsoft 365, sending email among them, in addition to reading and searching. Before members of a Team or Enterprise organization can use them, a Microsoft Entra administrator must consent to the updated permission set and an admin must turn the tools on for the organization.